`type` accepts one of two values in a `skills` entry for a Claude Managed Agents (beta) agent, and the value decides what belongs in `skill_id`. With `anthropic`, the entry refers to a pre-built skill, and `skill_id` is that skill's short name, for example `xlsx`. With `custom`, the entry refers to a skill authored in your workspace, and `skill_id` is the `skill_*` ID that was returned when that skill was created. Skills are reusable, filesystem-based resources of domain expertise.